`anthropic.NewToolResultBlock(block.ID, string(b), false)` creates the block that reports a tool's output to the Claude API in the Anthropic Go SDK. `block.ID` comes from the tool use block being answered, and `b` is the function's response serialized as JSON:

```go
b, err := json.Marshal(response)
if err != nil {
	panic(err)
}
toolResults = append(toolResults, anthropic.NewToolResultBlock(block.ID, string(b), false))
```

`toolResults` is a `[]anthropic.ContentBlockParamUnion`. It is sent as `anthropic.NewUserMessage(toolResults...)`, appended to the messages after the assistant's `message.ToParam()` entry.